**Q: Do MCP webhook subscriptions last forever once registered? I run the server and want to limit what I have to store.**

They normally expire. Under the Model Context Protocol (MCP) Events extension (SEP-3415, created 2026-10-05, status Final), webhook subscriptions are scoped by a TTL (time to live). The client suggests a lifetime, your server grants one, and the subscription expires if the client stops refreshing before the granted expiry.

The TTL is your server's resource-control knob. Short grants let you keep subscriptions as in-memory soft state, and expiry cleans them up. Long or no-expiry grants shift the durability and cleanup burden onto your server. To store as little as possible, grant short TTLs and let clients refresh with `events/subscribe`.